**Q: Our agent is defined in `./agents/summarizer.md` and deployed with `ant apply`. I assumed I'd have to list every agent and match by eye to find its ID. Is there a shortcut?**

Listing isn't necessary. Once `ant apply`, the `ant` CLI command that manages Claude Managed Agents resources as files, has run, you can read the IDs from `claude-lock.json`. That file has a `resources` part, and every entry in it is named after the file that defines the resource. Your agent's entry is therefore called `./agents/summarizer.md`, and its `id` field holds the value you want. Find the environment's ID the same way, under the name of its file. Those two values are what `ant beta:sessions create` expects in `--agent` and `--environment-id`.